A hobbyist wants an agent to control greenhouse fans through a small computer at home, and assumes this means opening a port and hosting a URL for Anthropic to call. The agent is built on Claude Managed Agents with a custom tool that the home computer executes.

No public endpoint is involved. The program on the home computer is the orchestrator, and it acts as a client, not a server. It already holds an SSE stream open to the session, authenticated with the hobbyist's Anthropic API key, and the agent's `agent.custom_tool_use` event arrives on that stream. After running an allowed call (one whose `evaluated_permission` is `'allow'`), the program sends `user.custom_tool_result` back via `events.send()` under the same key.

Both directions therefore use requests that the orchestrator itself makes, and nothing unauthenticated is listening. Any credential for the fan controller stays on the home computer, out of the agent's container.